Replicating many tables from a source application into a data warehouse is what Celigo Data Ingestion does through managed pipelines known as Celigo syncs. These pipelines offer, among other features, a historical backfill and incremental runs. Users who want AI help constructing them can turn to the Celigo plugin in the Claude marketplace, whose skill for this purpose is building-syncs.